# How to Request Zoom OAuth Scopes

Scopes are the permissions that limit a Zoom app's API access. According to the OAuth skill of the partner-built Zoom plugin (knowledge-work-plugins repository, Anthropic), where they are requested depends on the kind of app.

## Pick the scopes

Common Classic scopes include `meeting:read`, `user:read`, `recording:read` and `webinar:read` for viewing one's own meetings, profile, recordings and webinars, and `meeting:write` for creating or editing one's own meetings. To manage the account's meetings, users, recordings or webinars, there are `meeting:write:admin`, `user:write:admin`, `recording:write:admin` and `webinar:write:admin`. Team Chat bot access uses `imchat:bot`. Classic scopes may be combined with the more specific Granular ones in one app, as in `scope=meeting:read user:write:admin meeting:write:invite_links:admin`.

## S2S OAuth and Chatbot apps: configure at app creation

1. Go to the app in https://marketplace.zoom.us.
2. Click the "Scopes" tab.
3. Select the required scopes, Classic or Granular.
4. Click "Continue".

The token will include all configured scopes.

## User OAuth and Device Flow: request at authorization

Here the scopes go on the authorization URL as a space-separated `scope` parameter:

```javascript
const authURL = new URL('https://zoom.us/oauth/authorize');
authURL.searchParams.set('response_type', 'code');
authURL.searchParams.set('client_id', CLIENT_ID);
authURL.searchParams.set('redirect_uri', REDIRECT_URI);

// Request specific scopes (space-separated)
authURL.searchParams.set('scope', 'meeting:read user:read recording:read');
```

The user then sees a consent screen that lists the requested permissions, in this case viewing their meetings, profile and recordings, with Deny and Authorize buttons.